**What does SIGTERM do to Claude Code in print/SDK mode?**

*Our supervisor sends SIGTERM to headless runs. We used to find an interrupted turn and fake tool denials in the record afterwards. Has that changed, and is the exit code the same?*

Claude Code 2.1.236 (August 19, 2026) changed this. On SIGTERM in print/SDK mode, the process stopped recording an interrupted turn or synthetic tool denials on its way out. Two behaviors stayed as they were: any commands still running are terminated, and the process exits with code 143. Scripts that check for exit code 143 therefore keep working, while the extra interruption and denial entries no longer appear.